`workspace_created_incomplete` and the partial-save response both report an unfinished Admin API workspace request in Enterprise Frontier Safeguards (beta) on Claude Platform, yet they call for opposite actions. After `workspace_created_incomplete` on a create request, never resend, because the workspace exists already and another create produces a second one. After a response saying that some changes might have been saved and others not, do what its message asks and send the same request again. Changes that were saved aren't repeated.